The funding-digest skill, titled "Weekly Deal Flow Digest", belongs to the partner-built S&P Global plugin in Anthropic's GitHub repository anthropics/financial-services. Its instructions are in the file `plugins/partner-built/spglobal/skills/funding-digest/SKILL.md`. The skill generates a single-slide PowerPoint file (PPTX) that summarizes key takeaways from recent funding rounds and notable capital markets activity. Coverage follows the sectors or companies a user watches, and the data comes from S&P Global Capital IQ.